Exporting the right token does not guarantee that it gets sent. Picture a Python script that registers an Amazon S3 bucket through the Admin API for customer-owned storage, part of the Enterprise Frontier Safeguards beta. The required `org:admin` access token sits in `ANTHROPIC_AUTH_TOKEN`, yet the Python SDK transmits an API key. That happens when `ANTHROPIC_API_KEY` is set as well, and the `ant` CLI and the other Anthropic SDKs make the identical choice. The environment should look like this before the script runs:

```bash
unset ANTHROPIC_API_KEY
export ANTHROPIC_AUTH_TOKEN="<org:admin access token>"
```